**Is there a dedicated "key unavailable" message I can grep our Compliance API logs for?**

No such message exists for local session transcripts (sessions run on users' machines). When a customer-managed encryption key cannot be used, the messages endpoint returns the same 503 as for a passing fault: "Captured content is temporarily unavailable. Try again shortly." Searching for `not_captured` won't find these cases either, because an unusable key is never reported that way.

Repetition is the only signal. Group the "Captured content" 503s by organization, and look for one organization with a customer-managed key where the error keeps coming back. When you see that pattern, check the key's status in your key management service.